**What an offboarding checklist can't automate on AWS**

When a contractor leaves a trivia-game company, a checklist says to remove the person, cancel pending invitations, review keys and export a spending summary. A developer wants to script all four steps against Anthropic's Admin API, the endpoints under `/v1/organizations/*` that manage an organization. The company uses Claude Platform on AWS.

Most of the plan has no endpoint there. Claude Platform on AWS does not offer the Admin API endpoints for members, workspace members, invites, API keys or rate-limit reports. Both legacy reports are missing too: `GET /v1/organizations/usage_report/messages` and `GET /v1/organizations/cost_report`.

The spending export is still possible through the beta usage and cost analytics endpoints, `GET /v1/organizations/analytics/usage` and `GET /v1/organizations/analytics/cost`, sent through Amazon's gateway and signed with AWS credentials. The other groups that work are workspaces, customer-managed encryption key (CMEK) external keys and telemetry destinations.